# Design note: a dedicated activation tool for Agent Skills

**Context.** Our agent supports Agent Skills and its model can read files, so it could load each `SKILL.md` with a plain file read. A dedicated activation tool is required only when the model can't read files directly. For us it is optional.

**Decision.** We register `activate_skill`, a tool that takes a skill name and returns the skill's content.

**Reasons.** A dedicated tool offers five things over raw file reads:

1. Control over what is returned. The tool can strip the YAML frontmatter from `SKILL.md` or preserve it.
2. Structured tags around the content, which make skill text identifiable during context management.
3. A listing of bundled resources, such as `references/*`, delivered alongside the instructions.
4. A point at which to enforce permissions or ask the user for consent.
5. A way to track activations for analytics.

**Catalog placement.** The catalog, the list of skill names and descriptions that the model chooses from, goes into the description of `activate_skill` instead of a system prompt section. This leaves the system prompt clean and ties discovering a skill to activating it. System prompt placement also works and is more broadly compatible, but embedding is the cleaner option once an activation tool exists.

**Safeguards.** The tool's `name` parameter accepts only valid skill names, expressed as an enum in the tool schema, to prevent hallucinated skill names. In a session with no skills available, the tool is not registered at all.